The `error` event in `merchant_agent_runtime`, the merchant agent's Messages API turn loop in Anthropic's `commerce-agents` repository, has two origins. The runtime itself ends a turn with an `error` event carrying a plain notice in three cases: the model declined the turn, the turn went past the context window, or the turn showed nothing. An API or stream error is handled differently. It propagates out of `stream_turn`, and the host catches it and emits the `error` event, as `examples/demo_common/host.py` does.